`/login` is the Claude Code command that switches the authentication method, and it is how a developer moves from a Claude Console organization to Claude Enterprise. Once leftover Console credentials are removed, start Claude Code in the terminal and run the command:

```text
claude
/login
```

Select "Claude account with subscription", then pick the Claude Enterprise organization, taking care not to pick the Console org or a personal account. Authorize, return to the terminal, and confirm that the Enterprise organization is shown:

```text
/status
```